When an organic Facebook Page post needs to reach a person who will review it and publish it in their own authorized composer, the post has to be handed off in exact form. The Claude marketplace plugin Facebook Posts Skills - Automations.app lists a skill for preparing that handoff, called facebook-post-approval-packet. Publishing stays with the human, since the skill is limited to organic Page posts and excludes Ads, Reels and publishing.